A home renovation estimator saves only the visible answer from each Claude reply. When a customer changes one number, the developer wants Claude to build on the reasoning it already did.

In the Claude Messages API, that reasoning comes back in thinking blocks, separate from the answer. Claude keeps it when the whole response, thinking blocks included, goes back into `messages`. With the Python SDK and Claude Opus 5.6:

```python
client = anthropic.Anthropic()
messages = [{"role": "user", "content": "Tile cost for 20 m2 at $30 each?"}]

first = client.messages.create(
    model="claude-opus-5-6",
    max_tokens=16000,
    thinking={"type": "adaptive"},
    messages=messages,
)

messages.append({"role": "assistant", "content": first.content})
messages.append({"role": "user", "content": "What about 25 m2?"})

second = client.messages.create(
    model="claude-opus-5-6",
    max_tokens=16000,
    thinking={"type": "adaptive"},
    messages=messages,
)
```

The assistant turn holds all of `first.content`. The customer's follow-up comes after it, and a second `client.messages.create` call sends the full history.